During code review at a solar installer, a developer defends a shortcut: his client for Claude's Compliance API sends only the key, and the endpoint he tested answered fine. The reviewer asks what happens when the tool grows to call other `/v1/compliance/*` endpoints.

It will break on some of them. Omitting the `anthropic-version` header has two possible outcomes, depending on the endpoint. Some return a 400 `invalid_request_error`. The others accept the request and process it as version `2023-06-01`, which explains his passing test. The header is required on every request, and always sending it lets the same code work on every endpoint. He adds it to the client's shared headers with an available version:

```bash
curl --fail-with-body -sS \
  "https://api.anthropic.com/v1/compliance/activities?limit=1" \
  -H "x-api-key: $ANTHROPIC_COMPLIANCE_ACCESS_KEY" \
  -H "anthropic-version: 2026-10-21"
```